A chemistry homework grader has Claude reason at length and return scores in a fixed JSON layout. To speed up the first submission of each class, the developer clones that request, asks for no reply and fires it early. The API refuses it.

That early call is a prompt cache pre-warm, a Claude API request with `max_tokens: 0` that stores the prompt prefix without generating text. It fails with `invalid_request_error` if it enables extended thinking (`thinking.type: "enabled"`) or requests structured outputs through `output_config.format`. Either setting alone causes the rejection, because each requires generated output.

A pre-warm must therefore carry neither setting. Removing thinking has a catch: the thinking configuration and `output_config.effort` are rendered into the prompt, so a pre-warm that differs from real traffic can write an entry that is never hit. Checking `cache_read_input_tokens` on the real grading request shows whether the entry was read.